**Quickest way to get the knowledge-wiki quickstart running?**

Let Claude drive the setup from the quickstart's folder in anthropics/claude-quickstarts:

```bash
cd managed-agents/knowledge-wiki
claude "walk me through setting up the knowledge-wiki quickstart"
```

To do it by hand, install the requirements, set a contact name and email for EDGAR because the SEC asks for one, fetch the documents and open the notebook:

```bash
pip install -r requirements.txt
export EDGAR_USER_AGENT="your-name your-email"
python3 fetch_data_room.py --tier=core
jupyter lab distill_documents_into_knowledge_wiki.ipynb
```

The `core` tier is 8 filings and 2.8 MB of text, and it is the tier used for the run recorded in the notebook.